The Claude Platform migration guides are Anthropic's documentation for developers who run an earlier Claude version and want to switch to one of the latest Claude models. They are collected under the heading "Migration guides", and their stated subject is migrating from previous Claude versions. The destination models they cover are Claude Fable 5.2, Claude Mythos 5.2, Claude Opus 5.6, Claude Sonnet 5.6 and Claude Haiku 5.5.